`OnlyThisStacksAnthropicRoles` denies `s3:*` on a customer-held Enterprise Frontier Safeguards (EFS) bucket in Amazon S3 according to the caller's role ARN. The Terraform setup file gives it this condition:

```hcl
ArnLike    = { "aws:PrincipalArn" = "arn:${local.partition}:iam::*:role/anthropic-efs-*" }
ArnNotLike = { "aws:PrincipalArn" = "arn:${local.partition}:iam::${local.account_id}:role/anthropic-efs-${local.role_digest}-*" }
```

Here `role_digest` is 20 characters derived from the organization id, any user profile ID and the bucket name. Only pathless roles in the bucket's own AWS account that include those characters escape the denial. A companion statement, `NoAnthropicRoleUnderAPath`, refuses every `anthropic-efs-*` role located under a path.